Third-party tools and platforms, such as a web-based IDE, a cloud provider or a CI/CD platform, sometimes need a Claude API key. Uploading the key to one of them gives the developer of that tool access to the Claude Console account behind the key. A provider whose reputation the user doesn't trust shouldn't receive it. With any third-party provider, the key should always be added as an encrypted secret, and it should never be written directly into code or configuration files.